A junior administrator at a nonprofit is adding a tool server to the Claude Office add-in from his terminal. He isn't sure how to pass text full of braces and double quotes on a command line, or whether the list will reach everyone.

The key is `mcp_servers`, the list of customer-hosted MCP servers the add-in connects to. Its value is JSON sitting inside a shell argument, so he wraps it in single quotes when calling the `build-manifest.mjs` script from the `claude-for-msft-365-install` plugin:

```bash
mcp_servers='[{"url":"{{gateway_url}}/deepwiki/mcp","label":"DeepWiki","headers":{"Authorization":"Bearer {{gateway_token}}"}}]'
```

Placed in the manifest, this list applies to the whole organization. If some staff later need different servers, those per-user lists belong in the bootstrap endpoint, the customer-hosted HTTPS service that returns per-user JSON when the add-in starts.